**Which IAM action covers fetching batch results on Claude Platform on AWS? I can only find one "get" action for batches.**

That one action is the answer. `aws-external-anthropic:GetBatchInference` authorizes two routes: the one that returns a batch's metadata and the one that returns its results. A Deny on it blocks both reads at once:

```json
{
  "Effect": "Deny",
  "Action": ["aws-external-anthropic:GetBatchInference"],
  "Resource": "*"
}
```

A principal under this statement can read neither the metadata nor the results of a batch. Creating and listing batches are governed by other actions, `aws-external-anthropic:CreateBatchInference` and `aws-external-anthropic:ListBatchInferences`. To block batch processing as a whole, put all three actions in the Deny statement.